The Common Room `watchlist` skill finds hiring by querying Organizations with a nested `"JobOpening"` group (`jobOpeningFirstSeen` in the window) and news with a nested `"NewsItem"` group (`newsPublishedAt` in the window), both sorted by lead score. It doesn't request `recentJobOpenings`, which carries full job descriptions, or `recentNews` across many accounts, at about 5KB per account. The top 10 accounts get JobOpening or NewsItem queries with `organizationId` `eq` the account, limit 5, sorted descending by `firstSeenAt` or `publishedAt`. Other matches are listed by name as "hiring in the window" or "in the news in the window", with a count of those not read in detail.